**Decision guide: will my Claude subscription's API credits pay for this work?**

Some Claude plans include monthly credits for the Claude API. Three questions settle whether they apply to a given workload.

**1. Does the plan qualify?** Max, Ultra, and Team do, as long as the plan is active and in good standing. New subscribers become able to claim after 7 days. On Free, Pro, or Enterprise, the answer is no.

**2. Where does the work run?** The credits work only on the Claude Platform.

| Workload | Paid by the credits? |
| --- | --- |
| An application calling the Claude API | Yes |
| An agent on Claude Managed Agents | Yes |
| An agent built with the Claude Agent SDK | Yes |
| Experiments in the Claude Console playground | Yes |
| Claude Code sessions | No |
| Extra usage in the Claude apps | No |
| Claude through any cloud platform | No |

The cloud platform exclusion holds even when you use the Claude Console with that platform. Claiming the credits also leaves your usage limits in Claude and Claude Code exactly as they were, so someone who wants more room in Claude Code gains nothing from them.

**3. Is the amount enough?** An individual on Max has $100 USD each month, and an individual on Ultra has twice that, $200 USD. Compare that figure with what the covered workload is expected to cost in a month.